**Handling parsing complexity in MCP schemas**

Implementers worried that advanced JSON Schema features are hard to parse can rely on a well-tested validation library, which lets them weigh their parsing needs against compliance with the standard. Mature validators support these features well, and the features are part of JSON Schema itself. The worry surfaced in the Model Context Protocol (MCP) community while SEP-1330 (Elicitation Enum Schema Improvements) was being discussed, and SEP-1613, created 2025-10-06, recorded it along with this response. The features cited as examples were `oneOf` and `anyOf`.